**Running a procedure in a context of its own**

Aiko, a game developer, has a Claude Code skill that builds her project and packages the result. A skill is a `SKILL.md` file with YAML frontmatter at the top and Markdown instructions below. She is usually deep in a conversation about level design when she needs a build, and she would like the build to run in a context of its own.

One frontmatter line does this. Adding `context: fork` runs the skill in its own subagent context:

```yaml
---
name: package-build
description: Build the game and package it
context: fork
---

1. Build the project
2. Package the output
```

This contrasts with reference content such as a style guide, which runs inline so that Claude can use it alongside the conversation. The `context` field is among those Claude Code ignores in skills provided by an MCP server.